**Q: With RTMS on a Zoom webinar I'll get full streams from everybody, audience included, same as in a meeting. True?**

Not necessarily, so don't count on it. The Zoom plugin for Claude compares participant coverage across the three products that support RTMS, Zoom's media streaming over WebSockets. Meetings cover all participants, and Video SDK sessions also cover all participants. Webinars are the exception: panelists have full streams, and attendees may not. In other respects webinars resemble meetings closely. Both use a General App (OAuth), both identify themselves with `meeting_uuid` in the webhook payload, and the protocol after connecting is identical.